**Java SDK: can't find agents or sessions on my Anthropic client. Where are the Managed Agents methods?**

Look under the beta namespace. In the Anthropic Java SDK you call `client.beta()` first and then pick the Managed Agents resource:

- `client.beta().agents()` is for agents, the persistent objects that hold the model, system prompt and tools.
- `client.beta().environments()` is for environments, such as a cloud environment with its networking configuration.
- `client.beta().sessions()` is for sessions, each of which references an existing agent.

The parameter classes follow the same pattern in their package names. As an example, `EnvironmentCreateParams` is imported from `com.anthropic.models.beta.environments`, and `AgentCreateParams` comes from `com.anthropic.models.beta.agents`.